**React 18 as a peer dependency for Zoom's pre-built video UI**

Version 18 of both `react` and `react-dom` has to be present in a project that uses Zoom's ready-made video components, because React 18 is a required peer dependency. The partner-built Zoom plugin for Claude pins that version in its install command:

```bash
npm install react@18 react-dom@18
```

The components themselves, the Zoom Video SDK UI Toolkit, come from a separate package:

```bash
npm install @zoom/videosdk-zoom-ui-toolkit
```